`/legal-builder-hub:disable` is the command that the Legal Builder Hub `uninstall` skill, in Anthropic's claude-for-legal repository, tells Claude to suggest instead of uninstalling. It applies when a user wants a skill to stop running but wants to keep its files, for example to re-enable the skill later or to preserve its configuration.

```
/legal-builder-hub:disable
```